The `web_search` and `web_fetch` tool definitions have to pass through a model gateway unchanged, both of them, and arrive at a provider that runs them. This holds for any self-hosted Claude Managed Agents server that uses a gateway. Ask the gateway's owner to confirm it before you turn on web tools, because a gateway that rejects the definitions makes every turn fail for agents with the default toolset.